On Monday morning an old deployment pipeline can no longer trade its identity token for Claude API access. Nobody touched the pipeline, and the on-call engineer, Aisha, wants to know what changed and who changed it.

She looks at the federation rule that serves the pipeline, the `BetaFederationRule` object in the Claude API's beta organization endpoints. If its `archived_at` field holds a date-time, the rule is archived and rejects token exchange, which would explain the failure. The object also records who acted on it. `archived_by_actor_id` names the actor that archived the rule, `created_by_actor_id` the one that created it and `updated_by_actor_id` the one that last updated it. Each is a tagged ID beginning with `user_` or `svac_`, or null. Aisha finds `archived_at` set and a `user_` ID in `archived_by_actor_id`, which tells her whom to ask.